Lena, a frontend developer, hears that her platform team charts token counts per person and wonders what her Claude Code sessions send them.

Her organization set an OpenTelemetry collector in the Enterprise Admin Console. While she is signed in to the organization, Claude Code sends that collector telemetry about her sessions, including her computer user name and usage figures such as token counts. The organization chooses what else it includes:

* Her sign-in name or email, if **End-user attribution** is on
* Her computer's name and ID, if computer names are collected
* Her prompts, Claude's responses, and tool inputs and outputs, if content is captured

To see her own case, Lena runs this in Claude Code:

```text
/status
```

The **Telemetry** row shows where the telemetry goes and what it includes.